Priya coordinates translation for a publisher and has saved one agent per language in Claude Managed Agents, 24 in all. She wants a lead agent to be able to call on any of them.

The place to name them is the optional `predefined_agents` array in the subagents configuration of the beta Agents API. It lists the saved agents that the lead agent can spawn as session threads, and it holds at most 20 entries, so four of Priya's languages will not fit. An entry can be an agent ID string, an `agent` reference with an optional `version`, or `self` for the agent that owns the configuration.

```json
{"type": "enabled", "predefined_agents": ["<agent ID>", "<agent ID>"]}
```

The array defaults to null. Null and an empty list mean the same thing: no predefined agents at all.